Fields extracted before a rule change can be missing what the new rule reads. In the Claude Cookbook content moderation notebook (Python), ruleset version `active_v2` introduced the derived field `signup_bonus_over_1000`, a judgment absent from the first extraction of the fictional BetPeak ad. Evaluation therefore waited until the ad had been re-extracted against the updated derived fields with `extract_fields`.

```python
fields_v2 = extract_fields(submission, schema, active_v2["derived_fields"], image_path=img_path)
print(
    evaluate(
        active_v2["rules"],
        fields_v2,
        {"country": "US", "state": "NJ", "channel": "display", "advertiser_tier": "managed"},
    ).explain()
)
```